The Summ connector, which gives an AI assistant access to a Summ crypto tax account, is built for people with messy portfolios, according to its Claude marketplace listing. Summ spells out what that means: years of history, multiple exchanges and DeFi activity across several chains. The listing calls it equally useful for accountants reconciling a client's data before lodgement.